An entry such as `account_deleted` arrives from the Compliance API Activity Feed with `organization_id` set to `null`, since the event concerns the member's account and not a particular organization. Whether such an event is recorded depends on the member's email domain, which the parent organization must have verified. Events of this kind are the activities that belong to an account, or account-level activities.